**Header rules for captures fed to `drop_block_probe.py`**

`drop_block_probe.py` replays captured conversations against the first-party Claude API to test preserved thinking, the binding of `thinking` blocks to unedited history on models like Claude Fable 5.1. From a capture it uses two things, the request body and the `anthropic-beta` header, and it reads nothing else. Record only those. `x-api-key` and `Authorization` must stay out of every capture, and the probe prints a warning when it finds a credential in one.